A developer building a tabletop-game master on the Claude API hosts campaigns that run for many hours. She wants the story so far condensed into a summary so play can continue, and she finds two ways to have the server do it.

Both are forms of compaction, the Claude API's server-side summarize-and-continue edit. One is the token-threshold form, and the other is on-demand compaction. Where the platform offers on-demand compaction, Anthropic's docs prefer it to the token-threshold form.

The preference is conditional on availability. She should check Anthropic's Compaction documentation page for the current status and supported platforms, and choose on-demand compaction if the platform she deploys on has it. Whichever form she uses, compaction pays only in sessions long enough to need it, and the summarization call is billed like any other request.